**Which results survive a Claude migration's cost search?**

Suppose you have already scored three Claude model tiers at several effort levels, and then you discover leftover instructions and an old request parameter in your app. Those scores were all distorted by the leftovers, so they are unreliable guides to the cheapest configuration. To avoid that waste in an eval-driven search for lower cost, clean the prompt and the Claude API request settings first, once, at low expense. This opening step, which precedes the model × effort search, is the prompt and request-config audit.